A Claude Code cloud session runs on cloud infrastructure, which is Anthropic-managed by default. You can start and reach one from the Claude app for iOS and Android, signed in with a claude.ai account, which cloud sessions require. Pick a cloud session when two things are true: your repository is on GitHub, and the task should keep running after you put your phone away.